Lightning cables for iPhones, micro-USB for Android phones and proprietary camera connectors each served their own devices until USB-C offered a single universal connector. Anthropic uses this history to explain why large language models benefit from one shared format for linking to external systems. The format it has in mind is the Model Context Protocol, which Anthropic's October 2025 explainer sums up as "USB-C for LLMs."